A hotel group's concierge assistant answers guests from uploaded room guides, and managers keep asking when a guide was last swapped. The group runs three deployments, and the developer wants a history of file activity for each.

Where Files API requests are audited depends on how they are made:

- **Claude Console, a CLI sign-in or a Developer API key:** the Activity Feed of the organization's Compliance API.
- **Claude Platform on AWS:** AWS CloudTrail data events.
- **Claude Models on Google Cloud (Anthropic managed):** Data Access logs in Cloud Audit Logs.

Each of these has to be turned on before it helps. The Google Cloud logs carry an extra caveat: they can miss actions taken in the Claude Console. If a manager replaces a guide there, the developer needs the Compliance API switched on and should look in its Activity Feed.